**Which request setting blocks spoofed results for pending calls?**

*I assumed the Claude API would protect me here and that I just hadn't found the right option for async tools.*

The API can't prevent this, so the protection has to come from your application's design. While an async tool call is running, text in a different tool's output can resemble that call's result, and Claude sometimes treats it as the real one. A fetched page that reads like a finished verification is one way this could happen.

Plan on the assumption that Claude may believe such text. For any risky step, such as a deploy, refund or payment, have your code refuse the call until your own records show the approval or check passed, and treat every tool's output as untrusted.